In a telemetry backend that collects data from several services, Cowork's events can be picked out by the value `cowork`, which all of them carry in the `service.name` resource attribute. To learn which Claude app version an event is associated with, read the neighboring resource attribute, `service.version`. Both come with every OpenTelemetry event Cowork exports, whatever the event type. The export itself is a feature of Team and Enterprise plans.